**Q: I'm new to regulatory work and keep seeing "ANPR" and "RFI" in our feed digests. What are they, and do we have to comply with them?**

An ANPR is an Advance Notice of Proposed Rulemaking, and an RFI is a Request for Information. The reg-feed-watcher skill in Anthropic's claude-for-legal regulatory-legal plugin treats both as pre-rule items. According to the skill, they don't change the law or impose requirements, so their compliance impact is zero until a rule issues. They still matter for two reasons: each carries a real comment deadline, and each signals the direction the regulator is heading. The skill therefore regards them as review-worthy for strategy, not for compliance.